An automotive supplier finished configuring its new data arrangement with Anthropic this morning. The architect of its engineering-notes assistant drafts an announcement saying that from now on, on every platform, nothing is stored anywhere.

The arrangement is Enterprise Frontier Safeguards zero data retention (EFS ZDR), which is in beta, and the draft needs three corrections. The first concerns scope: for EFS ZDR, Anthropic's feature eligibility tables cover `api.anthropic.com` only. The second concerns timing: EFS ZDR applies once the setup takes effect, so he should confirm that before announcing anything. The third concerns meaning: under EFS ZDR, "not stored" means not stored by Anthropic, and Sealed Safety Data goes to the supplier's own storage. A feature marked "No" in the tables also remains outside the arrangement and follows its own documented retention policy, unless its Details entry says otherwise.